**Hook-created worktrees that `claude remote-control` keeps**

During cleanup by `claude remote-control`, Claude Code does not use git to delete a worktree that your `WorktreeCreate` hook made. If you have no `WorktreeRemove` hook, the working copy stays on disk. It also stays when your `WorktreeRemove` hook exits non-zero and leaves the directory in place. In either case, look at the terminal where `claude remote-control` runs, which shows:

```
worktree removal failed, kept: <path>
```